Dmitri has spent weeks tuning his Claude Code setup on a home workstation, with project configuration, tools and several MCP (Model Context Protocol) servers. He is visiting family with only a borrowed laptop, and his plan was to rebuild all of it there.

Claude Code Remote Control makes the rebuild unnecessary. It connects claude.ai/code or the Claude mobile app to a session running on his own machine, so his full local environment stays available: filesystem, MCP servers, tools and project configuration.

Before leaving, he runs `claude remote-control` in the project directory and keeps the workstation on with that process running. From the borrowed laptop he connects through claude.ai/code. He doesn't need to remember exact file locations either, because at claude.ai/code, typing `@` autocompletes file paths from his local project.